**`message.type` in the TypeScript Agent SDK**

`message.type` tells apart the messages that `query` streams in the TypeScript Claude Agent SDK. When it equals `"assistant"` and `message.message?.content` is present, the blocks in `message.message.content` hold either `text` (Claude's reasoning) or `name` (the tool being called). When it equals `"result"`, `message.subtype` gives the final result.

```typescript
if (message.type === "assistant" && message.message?.content) {
  for (const block of message.message.content) {
    if ("text" in block) {
      console.log(block.text);
    } else if ("name" in block) {
      console.log(`Tool: ${block.name}`);
    }
  }
} else if (message.type === "result") {
  console.log(`Done: ${message.subtype}`);
}
```